Unlimited patience and near-zero per-attempt cost are the traits that Anthropic's guide on Zero Trust for AI agents attributes to agentic attackers. Against an adversary able to grind through tedious steps at scale, the guide says, one class of defense degrades significantly. That class consists of mitigations that draw their value from friction instead of a hard barrier, and it includes rate limits, extra pivot hops, non-standard ports and SMS-based multi-factor authentication (MFA).